**Q: I signed in to the right org, but my Claude Agent SDK app still returns 403 on a conversation that began there. What steps should I go through?**

Start by unsetting any key or token from another organization, because it can override your other credentials. In Claude Code and the Claude Agent SDK, this 403 can occur on any model when you continue a conversation from another organization.

Then pick the credential that fits where the code runs:

- On your own machine, sign in to the organization the conversation came from.
- In a workload such as a CI job or a server, use that organization's Workload Identity Federation settings.
- With no sign-in or federation settings for that organization, use one of its Developer API keys.

Without any access to that organization, start a new conversation.